**Measuring a request before the boat-repair chat goes on**

A marina's repair assistant orders slow parts-availability searches, and the developer wants to display each request's size before sending it. Adding up the visible text gives a number that the developer doesn't trust.

Token counting on Claude Platform is supported with async tools, the Messages API tools whose results can arrive in later messages. It follows the same rules as a Messages request. The count includes three things that a tally of visible text can miss:

* the wait tool, which Claude calls to wait for a running call
* the text that the API adds to results
* any call that Claude still receives after a compaction summary

The marina app therefore counts the request as it will be sent, with the wait tool in `tools` and the parts-search results in `messages`, and shows that figure in place of its own estimate.